**When a fallback credit retry goes to the wrong place or can't be checked**

A fallback credit token (beta) from a refused Claude request can fail because of where the retry went. Sending it from somewhere other than where it was issued produces `wrong_platform`, `wrong_workspace` or `wrong_organization`, and the remedy is to retry from the refusal's origin. Choosing a model that isn't permitted as a fallback for that refusal calls for a permitted model and is reported as `invalid_target_model`. When the token simply couldn't be checked, resend the request without changes; that case is `temporarily_unavailable`. All these fixes work only within 5 minutes of the refusal.